`com.anthropic.models.messages.DocumentBlockParam` is the Anthropic Java SDK class whose builder offers `.fileSource(...)`. That method accepts the ID of a file uploaded through the Claude Files API, which is how a message identifies the stored file. Below, `meta` is the `FileMetadata` returned by `client.files().upload(...)`. If the file has expired, a message referencing it fails.

```java
import com.anthropic.models.messages.DocumentBlockParam;

DocumentBlockParam doc = DocumentBlockParam.builder()
    .fileSource(meta.id())
    .build();
```